Tineo describes itself as an alternative to TripIt. In its Claude marketplace listing, the travel-planning service says that it combines travel organization with three other things: conversational planning, travel search and collaboration. The conversational side includes telling Claude or the Tineo assistant what to add to or change in the Tineo itinerary.